**Design note: modeling prompt caching in a Claude API cost estimator**

Our estimator predicts spend for Messages API requests that use prompt caching, which reuses a stored prompt prefix across requests. These decisions shape it.

**One code path for both caching styles.** Automatic caching uses a top-level `cache_control` field, while explicit breakpoints use `cache_control` on chosen content blocks. Both run on the same caching infrastructure. Pricing is shared, and so are minimum token thresholds, context ordering requirements and the 20-block lookback window, the number of positions checked per breakpoint for an earlier cache entry. The estimator has no separate rate for automatic caching.

**No per-model support flag.** Every active Claude model supports both automatic and explicit caching. Availability does vary by platform: Amazon Bedrock (`bedrock-runtime`) returns a 400 error for the top-level field, so scenarios on that platform assume explicit breakpoints.

**Write rates keyed by lifetime.** A write with a 5-minute time to live is 1.25 times the model's base input price. A 1-hour write is 2 times.

**Read rates keyed by model.** Hardcoding 0.1x would be wrong, since that standard rate has exceptions. Claude Opus 5.6, Opus 5.5, Sonnet 5.6 and Sonnet 5.5 read at 0.05x. Claude Fable 5.2, Mythos 5.2, Fable 5.1 and Mythos 5.1 read at 0.025x.

**Modifiers applied together.** Cache multipliers stack with the Batch API discount, long context pricing and data residency.

**Cached tokens included in prompt length.** On a model priced by prompt length, cache reads and writes count toward that length. Claude Haiku 5.5, for example, has one price for prompts up to 100,000 tokens and another above it, so the estimator includes cached tokens before choosing the rate.